**Worked example: a four-row CSV through tres-import-contacts**

Suppose that a user saves this file from a European-locale copy of Excel and gives it to tres-import-contacts, the TRES Finance plugin skill for Claude Code that imports address labels into the TRES address book.

```
Contact Name;Contact Address;Contact Tag
Binance Hot Wallet;0xABC...;Exchange, Custodian
Vendor;0xDEF...;Vendor
;0x123...;
Vendor X;0xdef...;Vendor
```

**Opening the file.** Python's built-in `csv` module reads it with `encoding='utf-8-sig'`. That encoding handles the byte-order mark (BOM) which Excel adds to saved CSVs, and which could otherwise turn the first header into `\ufeffContact Name` so that it fails to match.

**Finding the delimiter.** A comma is tried first. Here the header row does not yield the expected columns, so the skill retries with a semicolon, a separator common in European-locale Excel exports, and the columns are found.

**Validating.** Names, addresses and tags are trimmed of whitespace. The third data row has no Contact Name, which means the user has not identified that address yet, so it is dropped; a row lacking a Contact Address would be dropped too. The first row's tag cell splits into `Exchange` and `Custodian`.

**Deduplicating.** Addresses are compared case-insensitively, so `0xDEF...` and `0xdef...` count as one address. The later row, Vendor X, is kept as the likely correction, and the user is warned.

**Reporting.** Claude states that the file has four rows, that one was skipped for a blank name, that one duplicate was found and that two rows remain to import. The preview table covers the first 10 importable rows (address, name, tags), so both appear, and Claude asks for confirmation.

**Checking existing contacts.** With fewer than 50 rows, the address book is not fetched, since doing so would add unnecessary delay.